**Confirming a worker's citations before writing the answer**

When a low-cost worker reports findings with source URLs, the lead is the agent that checks them and writes the synthesis. In a Claude Managed Agents (beta) multiagent session, each agent's tools come from its own config, so the lead needs web tools of its own. Copies of the lead are reserved for sub-analyses that demand its full capability. The web access comes from enabling `web_fetch` and `web_search` under `configs` in the lead's `agent_toolset_20260401`, passed as `tools` in the Python SDK.

```python
lead_tools = [{
    "type": "agent_toolset_20260401",
    "default_config": {"permission_policy": {"type": "auto"}},
    "configs": [{"name": "web_fetch", "enabled": True},
                {"name": "web_search", "enabled": True}],
}]
```